Stack Internal is a plugin in the Claude marketplace, the part of claude.com where plugins are listed and can be added to Claude. Its maker is Stack Exchange, Inc. The listing carries the tagline "Access trusted knowledge" and places the plugin in the category Reference docs. An "Add to Claude" link appears on the same page.